**The tradeoff of `excludeDynamicSections`**

`excludeDynamicSections` (`exclude_dynamic_sections` in Python), an option on the Claude Agent SDK's `claude_code` preset, moves text out of the system prompt without dropping it. Claude still receives that text, but in a user message. It consists of at least the auto memory directory's location and often the whole auto memory section. Instructions in a user message carry marginally less weight than the same text in the system prompt, so Claude may follow its auto memory guidance less consistently. Enable the option when cross-session cache reuse matters more than that. It needs TypeScript SDK v0.2.98 or Python SDK v0.1.58, or later.